**Q: My MCP server is written in Python. Does that rule out the Ruby client from the MCP tutorial? I assumed it only launches Ruby servers.**

It handles Python and Node servers too. In the Ruby Model Context Protocol (MCP) client tutorial, the `connect_to_server` method reads the server script's extension with `File.extname` and chooses the launch command from it:

```ruby
command = case File.extname(server_script_path)
when ".rb"
  "ruby"
when ".py"
  "python3"
when ".js"
  "node"
else
  raise ArgumentError, "Server script must be a .rb, .py, or .js file."
end
```

Your `.py` script will be started with `python3`, not `python`. A `.rb` file runs with `ruby` and a `.js` file with `node`. Anything else raises the `ArgumentError` shown above.